**Anthropic's Three Web Robots**

Anthropic accesses the public web for three purposes: to gather data for model development, to retrieve content at a user's direction, and to search the web. A separate robot handles each purpose. The split gives website owners transparency and choice, because an owner can admit the robots they want and limit the others.

*ClaudeBot* collects web content that could potentially contribute to training Anthropic's generative AI models, with the aim of improving their utility and safety. A site that restricts ClaudeBot signals that its future materials should be excluded from Anthropic's AI model training datasets.

*Claude-User* supports people who use Claude. When an individual asks Claude a question, Claude may access websites through the Claude-User agent, and site owners control whether their sites can be reached by these user-initiated requests. With Claude-User disabled, Anthropic's system cannot retrieve the site's content in response to a user query. The site's visibility for user-directed web search may drop as a result.

*Claude-SearchBot* works on search result quality. It navigates the web and analyzes online content so that search responses are more relevant and accurate. A site that disables it cannot be indexed by Anthropic's system for search optimization, which may reduce the site's visibility and accuracy in user search results.

All three robots respond to the same control, robots.txt, a file in which a site states its preferences for crawlers. ClaudeBot, Claude-User and Claude-SearchBot respect "do not crawl" signals by honoring the industry standard directives in that file.